Phase 1 (Mine) of Anthropic's On-Call Kit clusters resolved incidents from a team's history into proposed failure classes, while reserving some incidents untouched as holdouts for Phase 3. A human then reviews the proposals. In the kit's fictional web-shop example, 41 incidents came from 60 days of history, with 8 held out and 33 mined. Of five proposed classes, the human merged two that shared one upstream pattern ("card declines" and "3DS failures") and deleted a migration-era class that can't recur. Six incidents fit no class and were left uncategorized.